Project-based organization means creating a Claude Platform workspace for a specific project or product. A workspace is a division of an organization's API usage, and giving each product its own lets usage and costs be tracked separately for each one. A company with a customer chatbot and a set of internal tools, for example, could create one workspace for each and then read their consumption individually with the Usage and Cost Analytics API.